`otlp_resource_attributes` is a Claude for M365 configuration key that adds attributes of your choice to the OpenTelemetry resource of every span and log record the Office add-in sends to your custom collector. A deployment sets it through a manifest, ID token claims, or a bootstrap endpoint. The add-in ignores the key when users sign in with a Claude account. The value is one string of comma-separated `key=value` pairs, and in a bootstrap response it must be a JSON string, not an object or an array:

```json
{
  "otlp_endpoint": "https://otel-collector.example.com",
  "otlp_resource_attributes": "enduser.id=alice@example.com,team.name=platform"
}
```